Mariana manages credit exposure at a mid-sized equipment distributor, and her company already works with Claude every day. She wants to know whether Dun & Bradstreet's business risk data can be brought into Claude, and where she would find it.

It can, through D&B Risk Analytics, a plugin from Dun & Bradstreet listed in the Claude marketplace. The listing lives at claude.com/marketplace/plugins/dnb-risk-analytics and carries an "Add to Claude" button, which is how the plugin is added. Its tagline states its purpose in one line: "Execute risk workflows powered by the D&B Commercial Graph™". Dun & Bradstreet describes the D&B Commercial Graph™ as its source of relationship-aware business context, so the tagline tells Mariana that the plugin's risk workflows draw on that graph.